**We're moving a worker from Cloud Run to GKE. Surely GKE needs its own issuer and different Anthropic settings for Claude API federation?**

Not if you use GKE Workload Identity and bind the Kubernetes service account to a Google service account. With that binding, the GKE metadata server returns a Google-signed token like the one on Cloud Run and Compute Engine. The issuer is still `https://accounts.google.com`, the `email` claim is the same, and you fetch it from the same URL.

As a result, the Anthropic side of Workload Identity Federation (WIF) is configured identically: one Google federation issuer, and a federation rule matching `sub` and `email`. A cluster-specific issuer comes into play only if you skip the binding and use the cluster's own OIDC issuer instead.